# Decision guide: was the Claude Code binary never downloaded, or never put in place?

After an npm install of Claude Code, `claude` may still be the placeholder script that the native binary is supposed to replace. macOS and Linux print `Error: claude native binary not installed.` On Windows, PowerShell and CMD say they can't run `bin/claude.exe`, because that file is the shell-script placeholder. Two common causes need different fixes.

**Did you disable optional dependencies?** The binary arrives only as an optional dependency, so these settings prevent the download:

| Where | Setting to remove |
| :- | :- |
| npm | `--omit=optional` |
| pnpm | `--no-optional` |
| yarn | `--ignore-optional` |
| `.npmrc` | `optional=false` |

Remove the setting and reinstall. No JavaScript fallback exists, and rerunning `install.cjs`, the package's install script, can't place a file that never arrived.

**Did you disable install scripts?** With `--ignore-scripts`, or under some pnpm configurations, the platform package is downloaded but the postinstall step that puts the binary in place is skipped. Reinstall without the flag, or run the script yourself. Ask first if your organization restricts install scripts.

```bash
# Local install, from the folder you installed to
node node_modules/@anthropic-ai/claude-code/install.cjs

# Global install
node "$(npm root -g)/@anthropic-ai/claude-code/install.cjs"
```

**Is postinstall impossible in your environment?** Start Claude Code through its wrapper, which locates the downloaded platform package and launches it. Each start then costs one extra Node process.

```bash
node node_modules/@anthropic-ai/claude-code/cli-wrapper.cjs
```

When the wrapper answers `Could not find native binary package`, the platform package was never downloaded. Return to the first question and fix the optional dependencies before trying anything else.